**`actor` for a user in Get Token Usage By Dimension**

`actor` is the field of a row's `group` object that identifies who the usage is attributed to, in the beta Claude API endpoint Get Token Usage By Dimension (`GET /v1/organizations/analytics/usage`). In Anthropic's example response, a user actor has `type` set to `"user_actor"`, plus `user_id` (a `user_...` ID), `name`, `email_address` and the boolean `deleted`.

```json
"actor": {
  "deleted": false,
  "email_address": "user@example.com",
  "name": "Jane Doe",
  "type": "user_actor",
  "user_id": "user_01WxYzAbCdEfGhJkMnPqRsTu"
}
```